Re-pricing on an API basis means recomputing an eval's cost the way the Claude API bills cached tokens, using exact token counts from the cache breakpoints, in place of the eval harness's own token ledger. The step can shift a reported saving. In a measured Claude migration on a frontier-hard eval, the winning configuration read -43% against the old-model baseline on the ledger and about -40% after both arms (winner and baseline) were re-priced. Neither figure is an unfair comparison, since each one prices both arms on a single shared basis. Other apps should re-measure on their own eval.